**Identifying the thread or resource in a session trace**

To find which resource a Sessions API call touched, read `anthropic.session.resource.id`; after `anthropic.sessions.resources.add` it holds the ID of the newly added resource. The thread that a call targeted is in `anthropic.session.thread.id`. These sit next to the session attributes on `anthropic.sessions.<method>` OpenTelemetry spans from the Claude API and the Anthropic SDK. SDK-emitted versions carry extra data, namely the attributes shared by every SDK span for a request, as do SDK spans named `anthropic.messages.batches.<method>`.